A marketing-copy service generates reports overnight from its own servers, and each client pays for its Claude usage. The developer worries that a client whose one-hour credential has lapsed can no longer be charged.

By default that isn't a problem. In Linked billing, a feature of the beta Claude Platform OAuth, the app's operator service account can bill any linked customer without that customer's OAuth access token. The request names the customer's user profile, which is the record on the developer's side that the customer's Claude organization is connected to, and sets `bill_to: "user_profile"` in `billing_policy`.

This default is called operator-only authentication, and it keeps working after the customer's access token expires. Since all of this service's billed requests come from its own back end, it can bill as the operator service account and has no need for per-customer tokens.